A web designer reverted Claude to the previous layout in Chrome and in Firefox, then found that the side menu on his iPhone had changed too. Later he wants the redesign again.

The iPhone changed because Claude saves the layout choice and sidebar setup to the account. Switching from the new look back to the old look on a computer also switches the user's other devices, including an iPhone or iPad.

Returning works per browser. He clicks his initials or name in the lower left corner and selects "Try the new look" in each browser where he switched back, which for him means both Chrome and Firefox. The new look, a layout for Claude on the web and Claude Desktop, is in beta and rolling out gradually on Free, Pro, Max, and Ultra plans.